**Q: Building the host list for gateway mode in self-hosted Claude Managed Agents on Kubernetes. I need `api.anthropic.com` on it so the agent can call Claude, correct?**

Leave it off. With `egress.mode: gateway`, sandbox pods reach outside hosts through the egress gateway, and only the hosts that you list. These sandboxes don't need `api.anthropic.com`, because your server makes the model calls. Listing it also opens a way out: code that brings its own Developer API key can send data through that host.

Check every other entry just as carefully. Sandbox code can send data to any listed host that accepts uploads, and a Git host is one example. Include only the hosts that your agents' commands need.